Suppose your AI security server's hostname fails to resolve or resolves to a private address, the connection is reset or refused, TLS negotiation fails, or Anthropic has a network problem. Claude Enterprise Inference hooks report that as `DlpWebhookTransportError`. An unparseable endpoint URL, or one that isn't `https://` on port 443, stops the request from being sent and shows as `DlpWebhookBlockedError`. Both are in the `webhook_error` category. A fault within Anthropic's systems, where your server usually isn't contacted, is `DlpWebhookRelayError` in the `relay_error` category. The circuit breaker, which stops enforcement after sustained failures, counts none of the three.